**Steady traffic at a fixed pace**

Olu wants to send exactly paced calls to his transit-timetable MCP server. His own loop catches up after every pause by firing a burst, which muddies the results.

The MCP Inspector's load test has `--load-rate <n>`, which starts at most that many calls per second across all workers. Starts follow an even `1/rate` grid. When a slot is missed because every worker was busy, it is dropped rather than made up later, so a stall is never followed by a burst.

```bash
mcp-inspector --cli <server> --method tools/call --tool-name search \
  --tool-arg query=mcp --load --load-requests 500 --load-rate 50
```

Only with `--load-rate` does the summary include `plannedStarts`, `droppedSlots` and `achievedRate`, which let Olu compare the planned pace with the real one. Rates in the high hundreds per second and above are reached only approximately.